Imagine a shell that exports both `AWS_REGION` and `AWS_DEFAULT_REGION`. The beta SDK client for Claude Platform on AWS picks `AWS_REGION`, since `AWS_DEFAULT_REGION` is tried afterward, by all SDKs but Java. TypeScript and Rust go on to the AWS config file when neither variable is set, and Java consults the environment only through `AwsBackend.fromEnv()`. A value set in code outranks all of these. That option is `AwsClientOptions.AwsRegion` in C#, `AWSRegion` in Go, `.region()` in Java and Rust, `awsRegion` in TypeScript and PHP, and `aws_region` in Python:

```python
from anthropic import AnthropicAWS

client = AnthropicAWS(aws_region="us-west-2")
```